# Decision guide: does the MCP feature lifecycle policy apply to my change?

The Feature Lifecycle and Deprecation policy of the Model Context Protocol (MCP) covers how specification features are deprecated and removed and what SDKs must then do. These questions route a proposed change to the right process. A SEP is a Specification Enhancement Proposal.

**Is the subject a revision of the specification document?** Draft, Current and Final are revision stages, and the MCP versioning guide defines them. The feature policy does not.

**Is the subject a feature of the core specification?** Protocol messages, capabilities, transports, schema types and normative behavioral requirements all count, and the policy applies to them.

**Do you want to retire such a feature?** Check that one of the grounds holds. The feature may have been superseded by another covering the same use cases. It may pose a security, privacy, or interoperability risk that no in-place mitigation can address. Its adoption may be negligible against its maintenance cost, as indicated by ecosystem telemetry or SDK maintainer consensus. The Core Maintainers may also deem deprecation appropriate for any other reason. The vehicle is a deprecation SEP.

**Do you want to reverse a deprecation?** Write a SEP that supersedes the deprecation SEP and records the changed circumstances. It travels the same approval path as deprecation and returns the feature to Active. A later, second deprecation gets a fresh minimum deprecation window, the months a feature must remain Deprecated, measured from the revision in which the new deprecation takes effect.

**Do you want to alter the policy itself?** SEP-2596 adopted it, and changing it requires a Process SEP.